Getting either a near-instant answer or visible step-by-step extended thinking from a single model was the feature of Claude Sonnet 3.7, launched February 24, 2025. Image analysis came to another model that day, when Claude Haiku 3.5 gained vision support. For better overall performance with tools, Anthropic also released what it called a token-efficient tool use implementation on the same date.